**Turning thinking off for the summary call: OK?**

*Seems wasteful to think while summarizing.*

Keep it as the conversation has it. An on-demand compaction request on the Claude API (beta `compact-2026-09-04`) asks the server to summarize earlier messages, and it runs on the conversation's own model under the conversation's own `system`, `tools` and `thinking` settings. Copy those four across unchanged. What the request adds is the `compaction` field and a `max_tokens` roomy enough for a summary:

```json
{
  "max_tokens": 16000,
  "compaction": {"type": "summarize"}
}
```

Merge those two fields with the model, `system`, `tools`, `thinking` and the exact `messages` of a request you already sent, and include the beta header.